A legal operations specialist spends each morning reading tickets from engineers who want permission to use a library, and many arrive without a link to the code. He wants help inside the queue itself.

The `oss-review` skill in Anthropic's `ip-legal` plugin can work there when it is connected to Jira, Linear or Asana. With a connector, it can monitor incoming OSS (open source software) clearance requests and respond with guidance directly in the ticket by flagging incomplete info, asking for the repo link, and returning the license-family classification. It can also track clearance status across requests.

Without a connector, he pastes the ticket or describes the request, and requests are handled one at a time. To add a ticketing connector, he follows `CONNECTORS.md` at the root of the anthropics/claude-for-legal repository.